An operations engineer at a newspaper is tidying up after a vendor change: one set of access details in Claude Tag must be inspected and edited, and another removed. In the Anthropic Python SDK, each is a credential of a Claude Tag bundle, handled by the beta `credentials` resource. One credential lives at /v1/organizations/claude_tag/bundles/{bundle_id}/credentials/{credential_id}. `retrieve` sends GET and `update` sends POST to that path, and both return `BetaClaudeTagBundleCredential`. `delete` sends DELETE and returns a different type, `BetaClaudeTagDeletedBundleCredential`. All three take `credential_id` first and the bundle's ID as the keyword-only `bundle_id`. Below, `client` is the SDK client and `params` holds the request parameters:

```python
creds = client.beta.organization.claude_tag.bundles.credentials
creds.retrieve(credential_id, bundle_id=bundle_id)
creds.update(credential_id, bundle_id=bundle_id, **params)
creds.delete(old_credential_id, bundle_id=bundle_id)
```